Test logs from a website builder's template engine are full of HTML fragments, some of them written by outside contributors. The engineer wiring those tests into a Claude agent is about to pass the raw log back as the tool's answer. In a loop for async tools on the Claude Messages API, where a slow tool runs in the background and its output goes to Claude later, real output counts as untrusted. Its angle brackets, `<` and `>`, should be escaped before the text becomes the `content` of a `tool_result` block. Anthropic's Python example returns a fixed summary from its stand-in tool and flags the spot with a comment:

```python
# Real output is untrusted: escape its angle brackets.
return f"{package}: 227 passed, 1 failed (test_login)"
```

The engineer adds the escaping step where the real log replaces that string.